How can a script tell an action that the agent is holding for sign-off from one that went ahead? The developer of a museum's audio-guide publishing tool needs that distinction in order to ping the curator at the right moments only.

Claude Managed Agents (beta header `managed-agents-2026-04-01`) marks it on the tool event. Three event types can pause: `agent.tool_use`, `agent.mcp_tool_use` and `agent.custom_tool_use`. When one of them carries `"evaluated_permission": "ask"`, the call is paused and waits until the client answers.

Two permission policies produce that value. One is `always_ask`. The other is `auto`, in cases where it reaches no determination, so an agent set to `auto` can pause as well.

The script should check `evaluated_permission` on all three types, notify the curator on `ask`, and reply with a `user.tool_confirmation` event whose `result` is `allow` or `deny`. If nobody is watching the run, the answer is `deny`.